A String id and a Number version identify each saved agent that another agent can spawn as a session thread, in the `anthropic_beta_agents` data source of the Anthropic Terraform provider. Those fields are `id` and `version` in the entries of `subagents.enabled.predefined_agents`. Permission to define unsaved agents is expressed differently, through `disabled` and `enabled` nested attributes that list no attributes inside them, under `subagents.enabled.inline_agents`. The four paths below sit beneath `items.multiagent.multiagent_20261001`:

```text
subagents.enabled.predefined_agents.id
subagents.enabled.predefined_agents.version
subagents.enabled.inline_agents.disabled
subagents.enabled.inline_agents.enabled
```